**Q: My OAuth flow finishes without errors, so I figure the 401s and 403s from my Zoom Phone API calls can't be about tokens or scopes. Am I right?**

No. The Zoom Plugin for Claude, a partner-built plugin in the anthropics/knowledge-work-plugins repository, treats this exact case in its Phone troubleshooting guide, and both scopes and tokens are on the list. When OAuth works but Zoom Phone API calls return 401 or 403, the guide says to verify that the required scopes are present and that the app was re-authorized. It also says to confirm that the access token is current, meaning the refresh flow works. The last check is whether you are using the right app type and account context.